**Claude Tag Bundles and the Get Bundle endpoint**

A Claude Tag Bundle is a named set of access that Claude can use inside a Slack channel or a Slack workspace. Five kinds of access make up a Bundle: connectors, Plugins, repositories, credentials, and domains.

Two places manage Bundles, and they differ in what they allow. Creating a Bundle and editing it work both in claude.ai and through the Claude API. Two operations are reserved for claude.ai: changing the Bundle's connectors and deleting the Bundle.

In the beta organization part of the Claude API, one Bundle is read with Get Bundle:

```
GET /v1/organizations/claude_tag/bundles/{bundle_id}
```

The result is a `BetaClaudeTagBundle` object. A successful (200) response looks like this example:

```json
{
  "id": "id",
  "created_at": "2019-12-27T18:11:19.117Z",
  "description": "description",
  "display_name": "display_name",
  "instructions": "instructions",
  "type": "bundle",
  "updated_at": "2019-12-27T18:11:19.117Z"
}
```

The example carries an identifier, a display name, a description, instructions, the `type` value `"bundle"`, and two timestamps. It has no list of Plugins or repositories, because Get Bundle leaves out what the Bundle grants. A reader who wants those details calls other endpoints. Get Bundle Plugins gives the Plugins, Get Bundle Repositories gives the repositories, List Bundle Credentials gives the credentials without any secret, and List Bundle Domains gives the domains.